`key` is the browser toolset action in the Claude API's beta Messages reference that presses a key or a key chord, and `BetaBrowserKeyInput` is its input type. Two separators shape what gets pressed. A "+" joins modifiers to a key, and a space places presses one after another in sequence:

```
ctrl+a
cmd+shift+p
Backspace Backspace Delete
```

The first two lines are chords, and the third is a sequence of three presses.